An engineering lead preparing a recommendation on Claude Sonnet 5.6 might want a citable account of the safety testing the model went through and the choices Anthropic made about deploying it. Both topics, safety evaluations and deployment decisions, are recorded in one Anthropic document. That document is the model's system card, which can be read at https://www.anthropic.com/document/claude-opus-5-6-sonnet-5-6-system-card.